**Q: I keep retyping "bold the headers" in every new Excel chat with Claude. Can I save that somewhere, and will Word pick it up too?**

You can save it, but Word won't pick it up. In Claude for Excel, open Settings in the add-in sidebar and write your preferences in the Instructions field. They then apply to every conversation in Excel.

The field suits formatting conventions like "always bold column headers" or "format numbers with thousand separators", currency or locale preferences, and recurring context about your workflow.

Instructions set in Excel apply only to Excel. They are separate from the Instructions you set in PowerPoint or Word, so a preference you want in those apps has to be set there as well.